**Effort left unset: what value do I get?**

*None of our Claude API calls pass effort. Is the fallback identical whichever Claude model we name?*

It varies by model. Effort is the parameter that steers how much a model with adaptive thinking thinks, and its Claude API defaults are these:

- `medium`: Claude Opus 5.5, Claude Opus 5.6, Claude Sonnet 5.6 and Claude Haiku 5.5
- `high`: Claude Fable 5.2

Swapping Claude Opus 5.5 for Claude Opus 5.6 therefore leaves the default alone, while swapping it for Claude Fable 5.2 moves you from `medium` to `high` without any other edit. One exception matters if you also call other models: a Claude model with no default effort value listed doesn't support the effort parameter at all.